**Q: I'm new to this. One of our plugins has dozens of versions, but my request to the Claude Plugins API only shows 20. Can I get more at once?**

Yes. Twenty is the default page size of the List Plugin Versions endpoint, part of the Plugins API for Claude Enterprise organizations. The optional `limit` query parameter sets the number of items returned per page, and it accepts values from 1 to 1000. To ask for 100 versions per page:

```
GET /v1/organizations/plugins/{plugin_id}/versions?limit=100
```

When a Plugin has more versions than one page holds, take the `next_page` token from the response and send it as the `page` query parameter in the following request.